A beta header is the Claude API's way of unlocking something early. It gives a developer access to an experimental feature or a new model capability in the period before that feature or capability joins the standard API. One example is `managed-agents-2026-04-01`, the header required for Claude Managed Agents self-hosted workers, which are in beta on every model on the Claude API and Claude Platform on AWS.